**`CLAUDE_CONFIG_DIR` and your `~/.claude` instructions**

Setting `CLAUDE_CONFIG_DIR` stops Claude Code from loading `~/.claude/CLAUDE.md` and `~/.claude/rules`. Claude Code warns with `~/.claude/CLAUDE.md and ~/.claude/rules no longer load here because CLAUDE_CONFIG_DIR is set` or `~/.claude/CLAUDE.md no longer loads`. Keeping both takes two changes inside the `CLAUDE_CONFIG_DIR` directory. Add this line to its `CLAUDE.md` file:

```text
@~/.claude/CLAUDE.md
```

Then make its `rules` folder a symlink to `~/.claude/rules`.